An organization with many chat projects gets 100 rows per request from the Claude API's Get Chat Project Usage endpoint unless it asks for another size between 1 and 1000 through `limit`. To continue, the caller copies the opaque `next_page` cursor from the response into the `page` parameter of the following request, and stops once that field comes back null. Calls need a Claude Enterprise plan and a key scoped `read:analytics`.

```
GET /v1/organizations/analytics/apps/chat/projects?date=2026-03-02&page={next_page}
```